**One CI job runs both an Anthropic SDK script and `ant` commands against Amazon Bedrock. Do I need two settings for our bearer token?**

One is enough. Put the token, which replaces AWS credentials for calling Claude on Bedrock, in `AWS_BEARER_TOKEN_BEDROCK`. The `ant` CLI reads that variable, and the Anthropic SDK reads it when it resolves credentials from the environment. If the script should receive the token explicitly, give it to the client in code instead, as in Python:

```python
from anthropic import AnthropicBedrock

client = AnthropicBedrock(
    api_key="your-bearer-token",
    aws_region="us-west-2",
)
```

The CLI also needs a region, set through `ANTHROPIC_BEDROCK_REGION` or `--bedrock-region`, to send its request to the `bedrock-runtime` endpoint.